Knowing that a Claude app wrote `case_3.html` tells a human reviewer little about what the page looks like. The same is true of a plot or SVG the app generated, any other file the model wrote, a screenshot from a computer-use run, or an image or PDF supplied as input. The claude-api skill's eval hill-climbing workflow asks that the actual content of all of these be viewable for each case, and it calls this making artifacts visible.